For conversations that should stay out of chat history and should not be saved to Claude's memory of a user's projects and preferences, the Claude app has a dedicated mode. All Claude users got access to it on September 11, 2025, the same day Anthropic announced the memory feature itself. The mode is named Incognito chat.